Merging forty batches of 1,000 items into one batch of 40,000 frees no queue space on Claude's Message Batches API. Either way, 40,000 items count toward the limit, and each one stays counted until the model has successfully processed it. The unit being counted is the individual part of a Message Batch, which Claude Platform calls a batch request, and the cap is the maximum number of batch requests in the processing queue.